A former restaurant manager has an idea for software that would help kitchens plan their orders, and she wants to open a coding assistant tonight and start. Anthropic's guide "The Founder's Playbook: Building an AI-Native Startup" would have her wait. It says that startup success in 2026 requires the discipline of not building until the evidence justifies it.

The guide calls her current phase the Idea stage, the point where an idea meets reality. It lists four kinds of work for this stage: research, customer discovery, competitive analysis, and honest evaluation of disconfirming evidence, meaning evidence that counts against the idea. All four come before she asks Claude Code, an agentic coding tool, to generate her first line of production code. Her next steps are to study the problem, talk to possible customers, look at competitors and weigh whatever contradicts her.